**Where is the version history for my environment?**

*We tweak our Claude Managed Agents environment a lot, mostly hosts and packages. I want to look up which revision last week's session ran on, but I can't find version numbers anywhere.*

There aren't any. An environment in Claude Managed Agents (beta), the sandbox configuration that sessions reference by ID, is not versioned, so you have no revision number to match with a session.

Teams that update an environment often should track the changes themselves. For example, note what changed in the environment's `networking` or `packages` configuration and when. With that record, you can work out which configuration a given session used, which the environment ID alone won't tell you after several updates.